`"next_page": null` is the only end-of-list signal in the Claude Tag API, a beta available to Claude Enterprise organizations only. It means that the response has no cursor, so no more pages remain. The number of items on a page tells you nothing about the end: a page of Slack channels can hold fewer channels than the limit, or none, while still carrying a cursor. Keep requesting pages as long as a cursor is present.